**Create, edit or read a PowerPoint deck: three routes**

To change an existing presentation or start from a template, unpack the file, edit `ppt/slides/slideN.xml`, then zip it. This works because a `.pptx` is a ZIP archive holding XML. A deck made from scratch takes a different route: a script for the `pptxgenjs` library, producing a structured deck with a theme, layouts, placeholders and sections, except when the user wants a quick throwaway. For reading, `python scripts/slide_text.py deck.pptx` returns the content and `python scripts/thumbnail.py deck.pptx` gives a visual grid. This task-by-task split is how the `pptx` skill in Anthropic's anthropics/skills repository directs Claude.